Priya runs infrastructure for a small logistics company and keeps everything in Terraform. She wants her configuration to read what has been saved in one of the team's memory stores, without opening another tool.

The Anthropic Terraform provider, installed from the source address `anthropics/anthropic`, has a data source for this: `anthropic_beta_memories`, which lists the memories in a memory store. It has one required argument, `memory_store_id`, a string holding the ID of the store to list from. Store IDs take the form `memstore_...`.

```hcl
data "anthropic_beta_memories" "all" {
  memory_store_id = "memstore_..."
}
```

Every other argument is optional, so this block is already complete once Priya fills in the real ID. The provider is in public beta, and there may be breaking changes that require updates to her configuration.